**Q: Clinical-trial-protocol skill, full workflow: which steps, which files?**

The Full Workflow Logic of the clinical-trial-protocol skill, in Anthropic's anthropics/healthcare repository, runs six steps in order, numbered 0 to 5. Each step maps to a subskill file, a markdown file holding that step's instructions:

- Step 0: `references/00-initialize-intervention.md`
- Step 1: `references/01-research-protocols.md`
- Step 2: `references/02-protocol-foundation.md` (protocol sections 1-6)
- Step 3: `references/03-protocol-intervention.md` (sections 7-8)
- Step 4: `references/04-protocol-operations.md` (sections 9-12)
- Step 5: `references/05-concatenate-protocol.md` (final concatenation)

The first two steps collect the intervention details and research similar protocols. Steps 2 to 4 write the twelve protocol sections, and Step 5 joins them into the final document.